A travel-planning Model Context Protocol (MCP) server asks the client's model to draft itineraries. Its maintainer wants the model to look up the weather midway through, and her workaround is to scan the model's reply for phrases like "check weather" and then start over with a new prompt.

MCP Sampling, the feature by which a server requests generations through the client, has a structured alternative. The server includes a `tools` array, and optionally a `toolChoice` configuration, in its sampling request. The client's LLM can then call those tools, receive results and continue the conversation within a single sampling request flow.

This works only when the client has declared the `sampling.tools` capability; servers MUST NOT send tool-enabled requests otherwise. Sampling is also deprecated as of protocol version `2026-07-28`, so an existing server like hers SHOULD migrate to integrating directly with an LLM provider API.